# Worked Example: Reading a Workspace's Two Storage Settings

With `efs-2026-10-01` in the `anthropic-beta` header, the Claude API's Create Workspace response can describe two destinations inside `inference_data_privacy`. `safeguards_storage` covers the data that Anthropic's safeguards systems retain for the Workspace. `transcripts_storage` covers copies of the Workspace's transcripts and its cases, which are Anthropic's safety findings about those transcripts.

**First response fragment**

```json
{
  "safeguards_storage": {"type": "internal"},
  "transcripts_storage": {"type": "internal"}
}
```

Both values read `internal`, meaning no External Storage, yet the outcomes differ. Retained safeguards data still goes somewhere: to Anthropic's storage, or to the provider's storage when the Workspace is on a cloud provider's platform. Transcript and case copies, by contrast, are simply not made.

**Second response fragment**

```json
{
  "safeguards_storage": {"type": "none"},
  "transcripts_storage": {
    "type": "external",
    "external_storage_id": "<external storage id>"
  }
}
```

Here `none` reports that the organization's zero data retention applies. It does not prove that storage was detached, because the value holds even if External Storage is still attached. Only `safeguards_storage` can be `none`; the type does not apply to `transcripts_storage`. The `external` value sends transcript and case copies to the External Storage identified by `external_storage_id`.

`safeguards_storage` can be `external` as well, in which case the retained safeguards data goes to the External Storage named in its own `external_storage_id`.

For either field, the reported value can run ahead of actual behavior, since a recent change may not have taken effect yet.